Microsoft Foundry comes in two hosting forms, and they list different Claude models for turning off thinking in the Messages API. Hosted on Azure, it lists six, the fewest of any platform: Claude Opus 4.8, Sonnet 5 and Haiku 4.5, and, at `high` effort or lower only, Opus 5, Haiku 5.5 and Sonnet 5.5. Hosted on Anthropic, it adds Claude Opus 4.7, Opus 4.6, Opus 4.5 and Sonnet 4.6, none of which appear for the Azure-hosted form.